**Timeline: how long each part of a Claude strict tool request lasts**

Strict tool use, switched on with `strict: true` in a tool definition, holds Claude's tool inputs to a JSON Schema. A request that uses it contains a tool schema and message content (prompts and responses), and the two follow different clocks.

**The request arrives.** The compiled form of the tool schema is kept in a cache of its own, separate from message content.

**The response returns.** For prompts and responses, this is normally the end, because they are not retained beyond the API response. There are exceptions: a model's own data retention requirements may apply, and content may be kept where needed to comply with law or combat misuse. The schema can remain cached at this point.

**The tool is used again.** The schema's window is counted from its most recent use, so the first request is no longer the reference point.

**Up to 24 hours after the last use.** This is the limit of the temporary caching period for the schema.

The same split shapes two eligibility statuses. Zero data retention for strict tool use is qualified: prompts and Claude's outputs are not stored, the JSON schema is still cached for up to 24 hours since last use, and restrictions apply to Covered Models.

For applications that handle protected health information (PHI), the split also decides placement. PHI belongs only in prompts and responses, where HIPAA safeguards protect it. The cached compiled schema does not receive the same PHI protections.